`stopReason` is a field that comes back with every Claude response on Amazon Bedrock, and it states why Claude stopped generating. Python code reads it from the response like this:

```python
stop_reason = response["stopReason"]
```

An application that offers Claude tools inspects this value after each call. It reveals whether Claude finished its reply naturally or paused because it wants a tool to be run, and the code chooses its next step accordingly.